For a year, a platform engineer has shipped his coding agent with heavy reasoning switched on. A new model has arrived, and he asks whether the middle setting might finally be good enough.

Factory, a builder of enterprise AI coding agents, found that it was for them. On its internal evals, Claude Opus 5.5 at medium effort matched Claude Opus 5 at high effort while using 20 to 25% fewer output tokens. That made Opus 5.5 the first Anthropic model Factory would default to at medium effort; its default had historically been high. Effort determines how much a model reasons, checks and explores before answering. The finding is Factory's, reported in Anthropic's article "How to evaluate new models: four best practices from six teams." He can test it by scoring the new model at medium against the old one at high.